**The string `aws-external-anthropic` showed up twice in my notes on Claude Platform on AWS, once as a hostname and once as a "service". Did I copy something wrong?**

Your notes are right, because the same string plays both roles. It opens the endpoint host, which follows this pattern:

```
https://aws-external-anthropic.{region}.api.aws/v1/...
```

Here `{region}` stands for your AWS region, the value supplied through `AWS_REGION` or a constructor argument.

It is also the service name used when requests are signed with SigV4, AWS's request-signing scheme. A Claude Platform on AWS request is thus sent to a host that begins with `aws-external-anthropic` and is signed with the service name `aws-external-anthropic`. The region part has no default, so it must be configured.